A research coordinator gives Claude long, multi-step assignments and reviews only the finished product. Twice she has found, too late, a mistake made in an early step.

In Anthropic's Education Report "How people check Claude's work," Claude Academy participants who had missed one of Claude's errors described new practices they adopted afterward. Three of them fit her case:

- Require Claude to quote its source text first, before it offers a recommendation or analysis.
- Create approval gates at each step of a multi-step task instead of reviewing only at the end.
- Use multiple AI agents at once, with one producing the work and others checking different parts of it.

Approval gates address her symptom most directly: she reviews and approves each step before Claude starts the next. These practices come from a 129-person sample of mostly daily users.